A plugin can be missing on the first turn of a Claude Code run started with `-p`, the non-interactive mode flag. The cause is that installation happens in the background by default and may still be in progress. To hold the first query until plugins finish installing, set the environment variable `CLAUDE_CODE_SYNC_PLUGIN_INSTALL` to `1`, for instance in a settings file:

```json
{
  "env": {
    "CLAUDE_CODE_SYNC_PLUGIN_INSTALL": "1"
  }
}
```